No capability profile and no cost history are the two missing inputs that a bid/no-bid recommendation must announce. The first leaves nothing describing what the plant can build, and the second leaves no closed work orders showing what similar jobs actually cost. Either one weakens the recommendation, so the estimator has to be told. The Claude for Manufacturing plugin sets this out in its `customer-inquiry-intake` skill, under the heading "Two degradations that must be stated, not silent".